**Is there anything that helps Claude figure out which Twilio API to use? I'm new to Twilio and want to add text messages and login codes to my app.**

Yes, the Twilio plugin is meant for that job. It is listed on the Claude marketplace at claude.com/marketplace/plugins/twilio, where its tagline reads "Find the right Twilio API for SMS, voice AI agents, email and OTP." SMS covers your text messages, and OTP (one-time password) verification covers your login codes. The plugin lets you build SMS, voice, email and AI agent features using Twilio's docs and API specs, and it works inside both Claude and Claude Code. The listing page has an "Add to Claude" link.